The Python SDK's `client.organization.workspaces.rate_limits` resource has a `list` method that takes a workspace ID as its positional argument and returns that workspace's overrides from the Claude Rate Limits API. Looping over the result pulls in additional pages automatically. The default client reads an Admin API key from `ANTHROPIC_API_KEY`.

```python
import anthropic

client = anthropic.Anthropic()

rate_limits = client.organization.workspaces.rate_limits.list(
    "wrkspc_01JwQvzr7rXLA5AGx3HKfFUJ"
)

for entry in rate_limits:
    models = f" ({', '.join(entry.models)})" if entry.models else ""
    print(f"{entry.group.type}{models}")
    for limit in entry.limits:
        print(f"  {limit.type}: {limit.value}")
```